**Glossary: six names in a Claude Managed Agents event stream (Java SDK)**

Managed Agents calls in the Anthropic Java SDK live under `client.beta()`. A session reports its activity as events on a server-sent events (SSE) stream, and these terms cover much of what a client reads from it or sends back.

**Agent message.** An event carrying the agent's text. Test for it with `isAgentMessage()`, then print each content block that holds text:

```java
event.asAgentMessage().content().forEach(block -> block.text().ifPresent(textBlock -> System.out.print(textBlock.text())));
```

**Agent tool use.** An event announcing a tool call, recognized by `isAgentToolUse()`. The tool's name, useful as a progress line, comes from `event.asAgentToolUse().name()`.

**Evaluated permission.** A value on a tool-use event that reveals whether the call has paused for the client. The constant `ASK` marks a paused call. Its class is `com.anthropic.models.beta.sessions.events.BetaManagedAgentsAgentEvaluatedPermission`.

**Tool confirmation.** The event a client sends to answer a paused tool call. A call pauses for a decision in two situations: under `always_ask`, or under `auto` when there is no determination. The event is built with `com.anthropic.models.beta.sessions.events.BetaManagedAgentsUserToolConfirmationEventParams`, from the same package as the permission class.

**Session status idle.** An event, detected by `isSessionStatusIdle()`, that includes a stop reason. Idle alone does not say whether the client can stop reading.

**`requires_action`.** The stop reason meaning that the session is waiting on the client. The check is `event.asSessionStatusIdle().stopReason().isRequiresAction()`. A result of true tells the loop to continue reading the stream, and a result of false allows it to `break`.